`LegacyTitledEnumSchema` is an enum field type for Model Context Protocol (MCP) elicitation forms, which servers request with `elicitation/create`. The 2026-07-28 specification says it will be removed in a future version and that `TitledSingleSelectEnumSchema` should be used instead. It requires `type: "string"` and an `enum` string array. Its optional `enumNames` array holds display names for the enum values and is non-standard according to JSON Schema 2020-12.

```ts
interface LegacyTitledEnumSchema {
  type: "string";
  title?: string;
  description?: string;
  enum: string[];
  enumNames?: string[];
  default?: string;
}
```